**Developer API keys in the OpenAI SDK compatibility layer**

A Developer API key, obtained from the Claude Console, is the credential that Claude's OpenAI SDK compatibility layer expects. It goes where the OpenAI key used to be in the client configuration. One kind of key carries an added requirement: a personal or service account key scoped to the organization must be accompanied by the `anthropic-workspace-id` header on every request. Setting it as a default header on the client is one way to do that.